The Read tool in Claude Code used to have a stub, a short placeholder that said "file unchanged since your last Read". Claude Code 2.1.317, released on November 3, 2026, removed that stub. After the removal, reading a file a second time returns its content even when nothing in the file has changed.